`budget` is the argument of `client.beta.sessions.create(...)` that caps the cost of a Claude Managed Agents (beta) session. It has type `limit` and a `max_list_cost` object holding an `amount` and a `currency`. The amount is a string counted in cents, which makes `"2500"` a cap of $25.00. Dynamic workflow runs started in the session count toward that cap. In Python:

```python
budget={"type": "limit", "max_list_cost": {"amount": "2500", "currency": "USD"}}
```